**I'm building an error-code table for the Claude API's workspace creation call. Which statuses go with `user_profile_not_found` and `sandbox_egress_restricted`? I assumed 404 for the first.**

That assumption is wrong: `user_profile_not_found` comes with HTTP status 400, not 404. `sandbox_egress_restricted` comes with HTTP status 403. Both are codes that Create Workspace (`POST /v1/organizations/workspaces`) can return, and each appears as the value of `error.details.error_code` in the response body.

Because `user_profile_not_found` shares status 400 with other codes from this endpoint, such as `key_profile_mismatch` and `workspace_policy_violation`, key your table on the code string. `sandbox_egress_restricted` is the only 403 among the endpoint's own codes, though the general HTTP errors can also be returned.